Saving a private artifact that was created outside a chat still leaves a publish record in the Claude Compliance API, and with some artifacts so does editing stored content without making a new version. The count may not match saves one for one, because such edits and autosaves during continued editing may be logged periodically per person. Artifacts created in a chat differ: there the record marks the action that made the artifact publicly viewable. In `GET /v1/compliance/activities`, both cases use the type `claude_artifact_published`.